**Which threads does a system message reach in a multi-agent session?**

*I assumed a `system.message` in Claude Managed Agents gets broadcast to every subagent, so I was about to audit each subagent's model for compatibility. Necessary?*

No, and the broadcast assumption is mistaken. A `system.message` event, which appends system-level context during a session, lands on the primary thread only. For that reason the API validates just one model for mid-conversation system support: the agent's primary model. Subagent models are not checked.

If the primary model lacks support, the event is rejected with a `model_does_not_support_mid_conversation_system` validation error. An unsupported subagent model won't trigger that error. Keep in mind when you design the session that the event is delivered to the primary thread and not to subagent threads. Managed Agents is in beta.